A ticket at a pet-insurance quoting startup reads only "use our own encryption key for the quote assistant's workspace." The developer who picks it up needs to break it into subtasks and put them in order.

On Claude Platform on AWS, this is a customer-managed encryption key (CMEK) setup, and it has four stages in a fixed sequence:

1. Create the key in AWS KMS, using the key policy written beforehand.
2. Copy the new key's ARN.
3. Add that ARN as an encryption key in the Claude Console.
4. Attach the key to the workspace.

Each stage needs the result of the one before it. The fourth subtask deserves a warning label on the ticket, because attaching can't be undone. The workspace must also have no key attached yet, and it can't be the Default Workspace.